Picking a host is the first job for a developer at a brewery group who wants staff to read fermentation logs from claude.ai. One candidate machine is fully isolated. The other can reach the outside world only through the company's HTTP forward proxy, a server that relays outgoing traffic.

The second machine suits a Claude Enterprise MCP tunnel, the feature that makes a private Model Context Protocol (MCP) server usable as a custom connector in claude.ai. The tunnel stack, a few containers from Anthropic's published images, needs outbound connections. Its `tunnel-client` container connects out to Anthropic with a connect token and stays connected, and Claude's requests arrive along that path. The isolated host can't do this. An HTTP forward proxy is a supported way for the stack to reach Anthropic, and the tunnel's network requirements cover the hostnames, ports, and forward proxy settings involved.